**"Knowledge Graph Construction with Claude"**

"Knowledge Graph Construction with Claude" is a Capabilities guide in the Claude Cookbooks that builds a knowledge graph from unstructured text end-to-end. The work runs through named entity recognition, relation extraction, entity resolution, and multi-hop querying. For extraction, the guide relies on structured outputs so that the results are schema-validated. For deduplication, it uses Claude in place of string-similarity heuristics.